An online furniture shop has a Claude API agent that labels customer complaints. It resends its instructions and history at full input price on each turn, and the developer wants an idea of how much could be saved before considering a cheaper model.

Two free wins on Claude Platform apply, meaning levers that cut spend without touching quality. Prompt caching bills repeated context as cache reads. Input trimming, in Anthropic's measurement, meant image resizing plus tool search. On Anthropic's 20-issue triage job with Claude Sonnet 5, a run with caching off cost $3.36 USD. With caching and trimming both on, it cost $0.42 USD, a saving of 88% (87.5% from the unrounded means). Caching alone reached $0.57 USD, so the shop should enable caching first and trim afterward. The 88% figure belongs to that job and model.